A freelance developer has taken over a half-finished app that pulls live media out of Zoom meetings, and it misbehaves in a different way each day. She wants a first guess for each symptom before reading any logs. The RTMS skill in the partner-built Zoom Plugin for Claude (GitHub repository anthropics/knowledge-work-plugins) includes a Zoom RTMS troubleshooting guide whose quick diagnostics cover five cases:

| Symptom | Likely cause | Solution |
|---|---|---|
| Connection fails | Invalid signature | Check signature generation |
| Duplicate connections | Slow webhook response | Respond 200 immediately |
| No data received | Wrong media type | Check `media_type` bitmask |
| Connection closes | Missing heartbeat | Respond to `msg_type` 12 |
| Segmentation fault | Old Node.js | Upgrade to 20.3.0+ |

The guide labels these causes as likely ones. When her process crashes with a segmentation fault, the table points her first to the Node.js version.